Five Slack channels at a weather-data startup all need Claude to reach the same code repositories and the same outside websites. The engineer responsible keeps a spreadsheet of that access and repeats it for each channel.

A Claude Tag Bundle replaces the spreadsheet. Claude Tag is Claude working as a teammate in Slack, and a Bundle is a named set of access to your tools. The Claude Tag API attaches a Bundle to a Slack channel or to a Slack workspace.

The same API edits what the Bundle contains: its instructions, GitHub repositories, loaded plugins, service credentials, and allowed or blocked domains. The engineer can describe the forecasting team's access under one name and attach it where it belongs. The Claude Tag API is in beta and limited to Claude Enterprise organizations.